The `partner-briefing` skill belongs to EULER for Partner Managers, a Claude marketplace plugin for partner-relationship managers. It generates a briefing about a specific partner ahead of a meeting. The listing calls the briefing a "30-second read" and names three things that it covers: what the partner will want to discuss, what the manager should bring up, and key stats from the last 30 days.